**Glossary: terms for working with Claude's advisor tool**

The advisor tool is a beta feature (type `advisor_20260301` in the Messages API, header `advisor-tool-2026-03-01`).

**Executor.** The faster, lower-cost model that carries out the task and calls the tool.

**Advisor.** The higher-intelligence model being consulted, such as `claude-opus-5-6`. Anthropic's suggested timing block for coding system prompts presents it to the executor as "a stronger reviewer model." The block says that the call takes no parameters, because the conversation history (task, tool calls, results) is forwarded automatically.

**Orientation.** Finding files, fetching a source, seeing what's there. The timing block lets this happen before the advisor is called.

**Substantive work.** Writing, editing and declaring an answer. The timing block places the main advisor call ahead of it: before writing, before committing to an interpretation, before building on an assumption. Orientation is explicitly excluded from this category.

**Funnel-in sentence.** A line that you write yourself when the agent has a planner-like tool, for example a todo list. It tells the executor to call the advisor before that tool, so the advisor's plan flows into the planner. It supplements the early-call pattern that the suggested prompt already reinforces.

**Reconcile call.** One additional advisor call, prescribed by the suggested advice-handling block when data already retrieved points one way and the advisor points another. Rather than switching silently, the executor asks, "I found X, you suggest Y, which constraint breaks the tie?" The advisor may have underweighted evidence it saw, and asking is cheaper than committing to the wrong branch.

**Dangling advisor call.** An advisor `server_tool_use` block with no result. The response carries `stop_reason: "pause_turn"` when no client `tool_use` block in that turn awaits your result, and the advisor runs on resumption.